**Shape tokens for MCP Apps in Claude**

MCP Apps are interactive interfaces that appear inside Claude's conversational flow. The host client, meaning the Claude environment that displays the app, automatically supplies each MCP App with style variables in the form of CSS custom properties. Color and typography tokens are part of this set, and so are three groups that govern shape and depth: radius, border width, and shadow. An app that references these tokens looks native to Claude.

Radius tokens set how rounded a corner is. Six of them exist. The first four climb in steps of two pixels, and the fifth continues the pattern:

| Token | Value |
| :- | :- |
| `border-radius-xs` | `4px` |
| `border-radius-sm` | `6px` |
| `border-radius-md` | `8px` |
| `border-radius-lg` | `10px` |
| `border-radius-xl` | `12px` |
| `border-radius-full` | `9999px` |

The last entry, `border-radius-full`, breaks from the sequence with a value of `9999px`.

Border width is the smallest group, because it holds exactly one token. `border-width-regular` resolves to `0.5px`.

Shadow tokens supply drop-shadow values, and there are four: `shadow-hairline`, `shadow-sm`, `shadow-md`, and `shadow-lg`. The scale begins at `shadow-hairline` and ends at `shadow-lg`. The shadow names do not mirror the radius names exactly, since the radius group has `xs`, `xl`, and `full` entries that the shadow group lacks.